**Q: I need an investigation that takes several steps and draws on more than one data source. I believe Windsor.ai for Web Analytics has something built for that. Does it?**

It does. The Windsor.ai for Web Analytics plugin for Claude includes web-analytics-analyst, which the marketplace listing describes as a "Web analytics and SEO analyst for Windsor.ai." The listing says to use it for multi-step work across GA4 (Google Analytics 4), Search Console, Google Business Profile, Bing Webmaster Tools, PageSpeed Insights and the SEO and product analytics tools. It sits alongside the plugin's seven skills and its four slash commands.